An engineering lead at a startup that makes software for sales teams wants AI agents inside her own product. They would need to reach customer systems, handle several jobs at once, and run under firm controls.

Anthropic says developers can embed Claude into a sales platform or product through the API and Agent SDK, and it describes three parts of that work. For tools, Claude connects to CRM, engagement, and conversation-intelligence workflows through MCP. For running work in parallel, developers build specialized subagents for tasks like account enrichment, call scoring, and outreach drafting. For deployment, agents run in sandboxed containers with credential isolation, network controls, and audit logging supported by the SDK.

Her team could assign call scoring to one subagent and outreach drafting to another.